"We're on Google Cloud, so can we send poster links to Claude?" asks a developer at a vintage film poster marketplace. The reply depends on which of two offerings the account uses, because they differ for Claude vision even though both are stable.

Claude Models on Google Cloud (Google managed) accepts only base64 image sources, in which the encoded picture is embedded in the request body as `{"type": "base64", "media_type": ..., "data": ...}`. Its request size limit is also lower than the Claude API's. On that offering, the marketplace has to fetch each poster and encode it, because URL sources and Files API `file_id` sources are unavailable.

Claude Models on Google Cloud (Anthropic managed) is listed as stable for vision with no such note attached. The developer's first step is to confirm which of the two names matches the deployment.